The `storage` feature is one of the features that a customer's approval can cover when a platform offers Enterprise Frontier Safeguards (EFS) to its customers on Claude Platform. It can remain `inactive`, and the first thing to check is when the platform marked that customer. A mark made while the platform had only the zero data retention (ZDR) terms keeps `storage` at `inactive`, and the customer's status can stay `pending`. Any other cause goes to the platform's Anthropic account team. A platform without an account team contacts the Anthropic sales team.